Narration, requests for hive data and status notices all arrive through one connection in a beekeeping log app, and the developer must route each to the right handler.

A Python loop over a Claude Managed Agents event stream does this by branching on `event.type`:

```python
with client.beta.sessions.events.stream(session_id=session.id) as stream:
    for event in stream:
        if event.type == "agent.message":
            ...  # the agent's text
        elif event.type == "agent.custom_tool_use":
            ...  # a call to one of the app's own tools
        elif (event.type == "agent.tool_use" or event.type == "agent.mcp_tool_use") and event.evaluated_permission == "ask":
            ...  # paused: send user.tool_confirmation
        elif event.type == "session.status_idle":
            if event.stop_reason.type != "requires_action":
                break
        elif event.type == "session.status_terminated":
            break
```

`agent.message` carries what the beekeeper reads, and `agent.custom_tool_use` signals a custom tool call, which `evaluated_permission` clears or holds. `agent.tool_use` and `agent.mcp_tool_use` need confirmation when that field is `"ask"`. The two session statuses decide when to stop, except that an idle status with `requires_action` means the session awaits the client.